A finance report that covers chat, Cowork, and Chat and Cowork unified needs three product values in one request to the Claude Enterprise Analytics API. The query string states the parameter name once per value, each time followed by a pair of square brackets:

```
products[]=chat&products[]=cowork&products[]=chat_cowork_unified
```

This repeat-per-value form is called bracket notation, and the API uses it for its list parameters.